**Play Sheet Music: a plugin in the Claude marketplace**

Play Sheet Music is a plugin listed in the Claude marketplace on claude.com. Its listing sits at `https://claude.com/marketplace/plugins/play-sheet-music`, under the marketplace's plugins path, and it describes the plugin in a single sentence: "Ask Claude to generate and play some sheet music for you with a visual component."

That sentence names three things that a user can expect from a request:

- **Generation.** The user asks Claude to produce sheet music, meaning music written down in notation.
- **Playback.** The same request covers playing the music, so the plugin is meant to do more than write a piece out.
- **A visual component.** The generated and played music comes with something to look at.

The interaction starts with the user, who asks Claude for the music. The description is addressed to that person directly, and it presents the result as music made "for you."

Besides the name and the description, the listing carries one control, a link labeled "Add to Claude," which opens in a new tab. The description appears twice on the page, once under the plugin's name and once below that link.